`cacheScope: "public"` on a Model Context Protocol (MCP) 2026-07-28 result, such as a `ListResourceTemplatesResult` or `ReadResourceResult`, declares that the response holds no user-specific data. Because of that, any client or intermediary MAY cache the response and serve it across authorization contexts. A shared gateway and a caching proxy are examples of such intermediaries. The other permitted value of `cacheScope` is `"private"`.